**Four diffs to an MCP tunnel `values.yaml`, and when each applies**

Anthropic's Helm chart deploys MCP tunnels on Claude Platform (research preview) to Kubernetes as a single Deployment. Configuration starts from the chart's default values:

```bash
helm show values \
  oci://us-docker.pkg.dev/anthropic-public-registry/charts/mcp-tunnel \
  --version 2.1.0 > values.yaml
```

The edits below assume programmatic access, where the chart's setup component authenticates through a Workload Identity Federation rule.

**Attach to a tunnel made in the Claude Console.** An empty `id` tells the setup hook to create a tunnel during install. A `tnl_...` value points the release at an existing one.

```diff
 tunnel:
-  id: ""
+  id: "tnl_..."
```

**Rotate the tunnel token.** Raising `tokenVersion` takes effect on the next upgrade of the release.

```diff
 tunnel:
-  tokenVersion: "1"
+  tokenVersion: "2"
```

**Target a non-default workspace.** This edit is half of the job. The federation rule's service account must also be added to that workspace, because the Tunnels API authorizes against the service account's workspace memberships.

```diff
 api:
   wif:
-    # workspaceId: "wrkspc_..."
+    workspaceId: "wrkspc_..."
```

**Match a rule that kept the Console's suggested audience.** The Console form proposes `https://api.anthropic.com`, whereas the chart's default is the schemeless `api.anthropic.com`. Authentication fails unless the two strings are identical byte for byte.

```diff
 api:
   wif:
-    audience: api.anthropic.com
+    audience: https://api.anthropic.com
```

The `audience` edit is unnecessary when the rule's audience is set to `api.anthropic.com`, which is the other way to resolve the mismatch.